A fintech platform team rehearses an upgrade of self-hosted Claude Managed Agents on Kubernetes. They scale a Deployment to zero, and soon its pods are back. Argo CD manages the cluster with automated sync turned on.

A tool such as Argo CD can undo changes made during the upgrade and restart what you stop. Turn off its automated sync at the start of the maintenance window, before stopping the old release's dispatcher (which manages sandboxes), sandbox pods, and servers.

Sync stays off until two conditions hold:

- Everything runs again.
- The tool's source matches what you deployed.

For this team, the second condition means updating what Argo CD syncs from so that it reflects the newly deployed release and settings. They turn automated sync back on only after confirming both conditions. The same applies to any similar tool that manages the deployment.